**I'm writing a parser for revoked OAuth connections in Claude's compliance activity feed. I assumed that when there's no particular cause, `reason` comes back as `unspecified`. Is that right?**

No. The schema for `platform_oauth_connection_revoked` in `GET /v1/compliance/activities` lists `unspecified`, but that value is never recorded. Instead, `reason` is absent in four cases: a person revoked the connection directly (check `actor` to see who), the app revoked it, a system actor revoked it for a cause outside the listed values, or the record is an older one.

Your parser should handle `superseded` and `refresh_token_reused`, accept a missing or null `reason`, and tolerate new values. More may be added over time, so treat anything unrecognized as simply another reason.